A firewall in front of an MCP tunnel deployment on Claude Platform, a feature in research preview, sees egress on port 7844 with no inbound port open. Yet MCP requests from Anthropic still arrive at servers behind it. Both are true because cloudflared, the connector in your network, opens the connection to Cloudflare's tunnel edge and the requests ride back in over it. That connection direction alone is what the term "outbound-only" describes.